**Our repos live on a /net/<host> automount. On an older Claude Code build, every `/add-dir <subdirectory>` failed with "couldn't be resolved to a real location." Were our directories broken?**

They were fine. Before v2.1.261, Claude Code showed that message for every `/add-dir <subdirectory>` whenever the working directory was on a `/net/<host>` automount. Claude Code declines to resolve paths on such mounts by design, so the message appeared regardless of the directory's state, and repeating the command couldn't change the result.

Apart from that pre-v2.1.261 automount case, the message has its normal meaning: Claude Code couldn't find the subdirectory's real location, so it skipped the subdirectory's skills, commands, and agents while leaving file access alone. The usual fix there is to check that the path is a real directory inside the working directory and retry.